**How do I block bypassPermissions mode for everyone in Claude Code?**

Use `disableBypassPermissionsMode` in managed settings, which the platform team deploys through mobile device management (MDM) or the admin console. The key goes inside the `permissions` object, and its value is the string `"disable"`:

```json
{
  "permissions": {
    "disableBypassPermissionsMode": "disable"
  }
}
```

With this in place, nobody can enter `bypassPermissions` mode. An engineer's own settings files, project files and `--settings` values can't override a value set in managed settings. Auto mode is controlled by a separate key, `disableAutoMode`, which sits at the top level of the file instead of under `permissions`.